A technical writer for a crop-advisory app is drafting a help article for the farming cooperatives that license it. A cooperative has asked what "safety data" actually consists of when its members chat with Claude, and the draft so far says only "logs".

The accurate term in Enterprise Frontier Safeguards (EFS) is Sealed Safety Data, which means encrypted copies of prompts and responses. For each cooperative, those copies and their related metadata go to a storage bucket. There are two possible holders of that bucket: the company that runs the app, or the cooperative itself. The article can therefore state the contents (encrypted prompts and responses, plus related metadata) and name which of the two holds the bucket. EFS covers eligible customers on supported models, and offering it to customers is a beta capability that needs Anthropic's approval.